**There's a bug report in a Slack thread. Is "@Claude fix this" enough, or should I say more?**

Say which repository the bug is in and what you want back. The Claude Tag starter prompt for fixing a bug includes both:

```text
in acme/data-pipeline, reproduce the bug in this thread, fix it, and open a draft PR
```

Here `acme/data-pipeline` is the example repository, so replace it with your own. The phrase "the bug in this thread" points Claude at the report already posted in the Slack thread. The prompt then lists the steps in order: reproduce the bug, fix it, and open a draft pull request as the deliverable.